**Checking whether Rapid7 Bulk Export fits a task**

A team considering the Rapid7 Bulk Export plugin can compare its task with what the plugin's Claude marketplace listing states. Three questions cover the ground.

*Which data is involved, and how is it analyzed?* The plugin is for vulnerability data from Rapid7 InsightVM. It exports that data and analyzes it via SQL queries, so a matching task is one that starts from InsightVM data and can be pursued in SQL.

*Does the task depend on a particular capability?* According to the listing, three are supported. One is cross-cloud vulnerability tracking, another is prioritization based on EPSS, and the third is the reuse of exports. These are the listing's own claims, and it states them without further detail.

*Which tools are available?* The plugin provides eight. Four have export in their names: `start_rapid7_export`, `check_rapid7_export_status`, `download_rapid7_export` and `list_rapid7_exports`. The other four are `load_rapid7_parquet`, `query_rapid7`, `get_rapid7_schema` and `get_rapid7_stats`.

As an example, a security analyst who wants to prioritize InsightVM vulnerabilities by EPSS, and to track them across clouds, is asking for two of the three capabilities that the listing names. The listing is at https://claude.com/marketplace/plugins/rapid7-bulk-export and carries an "Add to Claude" link.